**`(allowModsToOverrideDenyRules)` in a Claude Code message**

A message containing `(allowModsToOverrideDenyRules)` comes from Claude Code's built-in guard, which can refuse a mod's answers. It means a hook in your mod, such as `tool.check`, tried to loosen or reword the decision that the message names. The decision stands regardless. To fix the hook, return what `await next(e)` gives you, or a stricter decision. You'll see the message in both the transcript and the debug log, except in a `claude -p` run, where it goes to the debug log.